If a PDF sent to Claude contains both paragraphs of text and embedded images, only the text can serve as a cited source for Claude's claims. Images are never citable, whether or not they sit inside a PDF. This text-only boundary belongs to citations, the Claude API feature that returns the passages supporting an answer.